Neither the larger cap nor the extra access given to a Claude Enterprise responder is meant to remain after the incident system reports a close. The access ends when the member leaves the incident-responders group, which is done with `DELETE /v1/organizations/rbac_groups/{rbac_group_id}/members/{user_id}`. The cap depends on history. A member who previously had an individual cap gets the recorded amount written back through the Spend Limits API. For a member who had none, the temporary override is dropped using `DELETE /v1/organizations/spend_limits/{spend_limit_id}`.